**I write crontabs all the time, but Claude Code Desktop won't take my expressions with day names, `7` for Sunday, or 15-minute intervals. Is its cron in UTC or otherwise different?**

It isn't UTC. The **Custom** schedule for a local scheduled task evaluates your cron expression in your local time. This one runs at 9:00 AM each day:

```
0 9 * * *
```

Three rules explain your problems. Days of the week and months have to be numbers, because names aren't accepted. Sunday is written as `0`, and not as `7`. The form also rejects any expression that fires more often than once per hour. For a shorter interval, ask Claude in a local Desktop session to set the schedule, since Claude isn't bound by that hourly limit.